**Drawing the line between inside and outside**

An engineer sketching an agent's architecture needs to know which boxes sit next to the code the agent executes. For Claude Managed Agents, a beta feature, the inner box contains shell commands issued through `bash` and operations performed by the file tools. The loop that runs the agent, the history of the session, and the secrets stored in vaults all belong outside that box by design. The inner box is called the sandbox.